# Decision guide: which cancellation route fits your Claude subscription?

To end a Claude Pro, Max, or Ultra plan, start by recalling how you got it.

**You signed up on claude.ai or in Claude Desktop (Mac, Windows, or Linux).**
Cancel from your settings. Sign in through a web browser or launch the desktop app, click your initials or name at the lower left, and pick "Settings." Under Settings > Billing, click "Cancel."

**You signed up in Claude for Android.**
Your Android device handles the subscription and payment directly, and the cancellation finishes in Google Play.
- If the app is still on the device, open the side menu, tap the gear (or your initials or photo) at the bottom, tap "Billing," tap "Manage subscriptions," and follow the Google Play prompts.
- If you've removed the app, use the Play Store resource "Cancel, pause, or change a subscription on Google Play."

**You signed up in Claude for iOS.**
Here the iOS device manages the subscription and payment directly, so turn to that device to cancel.

**Your current plan was a gift.**
Think about what follows before you cancel. You hold on to a cancelled gifted plan through the gift's end date, and then the account goes to the Free plan. Resubscribing ahead of that date leaves the gift's end date unchanged, and the paid plan you were on before the gift won't start up again.